No verdict from the server can end in two different ways under the `auto` permission policy of Claude Managed Agents. In one, the call pauses with `evaluated_permission: "ask"`, and you answer with a `user.tool_confirmation` event. In the other, the call is not held for approval and shows `evaluated_permission: "deny"`; a confirmation sent for that event is rejected with a 400. Both events carry the same marker in their `evaluation` object for the missing determination: `reason_code: "indeterminate"`.